**`user_profile_not_billable`: an ordered troubleshooting path**

This `403` from the Claude API, part of Claude Platform OAuth linked billing (beta), has causes to work through in a set order:

1. The credential on your request.
2. Whether you turned off operator-only authentication.
3. The customer's organization.
4. Something that only Anthropic can see.

Linking the same organization again can fix the second item and no other, so identify the cause before asking for it. Item 4 applies when the customer shows as **Linked** and the request is correct: send a refused request's ID to Anthropic support, or to your Anthropic account team if you have one.